# Code review: two drafts of a TypeScript MCP server's startup

A pull request finishes a weather server built on the TypeScript MCP SDK, with the tools `get_alerts` and `get_forecast`. The goal is to support clients on MCP protocol revision 2026-07-28 as well as 2025-era clients that begin with `initialize`.

**Draft 1**

```typescript
const server = buildServer();
server.connect(new StdioServerTransport());
```

*Reviewer:* This compiles, but it misses the goal. A server wired by hand like this only serves 2025-era clients. Please switch to `serveStdio`, which handles both.

**Draft 2**

```typescript
const server = buildServer();
serveStdio(() => server, { onerror: (error) => console.error(error) });
```

*Reviewer:* The factory here hands back one shared instance. `serveStdio` invokes its factory each time it needs a server, and one of those calls is for a `server/discover` probe whose instance is thrown away if the client falls back to `initialize`. That is the reason for constructing a fresh `McpServer` on every call. Pass the builder itself:

```typescript
function buildServer(): McpServer {
  const server = new McpServer({ name: "weather", version: "1.0.0" });
  // register get_alerts and get_forecast here
  return server;
}

serveStdio(buildServer, { onerror: (error) => console.error(error) });
```

*Reviewer, on testing:* An MCP Inspector run without an era flag would not have caught Draft 1, since the Inspector's default is the `legacy` protocol era, which tries only the 2025-era handshake. Ask for the `modern` era, which checks 2026-07-28 clients:

```bash
npx @modelcontextprotocol/inspector --cli node build/index.js --protocol-era modern --method tools/list
```

Repeat it with `--protocol-era legacy` to cover the older clients.